**Q: My users step away for 20 to 45 minutes between every message. I read that cache keep-alives save money on Claude Opus 5.5. Does that hold for me?**

Not for your pattern. A keep-alive is a `max_tokens: 1` request that refreshes the 5-minute prompt cache. In Anthropic's September 2026 triage measurement on Claude Opus 5.5, keep-alives cost more than the 1-hour setting when every turn followed a pause: 4% to 6% more at 6 minutes, 9% to 10% at 20 minutes, and 56% to 58% at 45 minutes. The savings appeared with occasional pauses. With 5% and 10% of turns paused, keep-alives cost 8% to 18% less: 8% to 13% at `medium`, the default effort, and 10% to 18% at `high`.